The Chargebee plugin for Claude lists eight product lookup tools, each starting with the prefix `products_lookup-`:

```
products_lookup-search_plans_tool
products_lookup-search_addons_tool
products_lookup-retrieve_plan_tool
products_lookup-retrieve_addon_tool
products_lookup-retrieve_item_tool
products_lookup-retrieve_item_price_tool
products_lookup-list_item_prices_tool
products_lookup-list_items_tool
```

By name, two of them search, four retrieve and two list. The objects that they cover are plans, addons, items and item prices. This is the largest lookup group in the plugin's Claude marketplace listing.